**Which Claude models can produce really long outputs, past the normal cap, and how do I switch it on?**

Use the Message Batches API with this beta header, which raises the limit to as many as 300k output tokens:

```text
output-300k-2026-03-24
```

The supported models are Claude Opus 5.5, Claude Opus 5, Claude Sonnet 5.5, Claude Sonnet 5, Claude Haiku 5.5, Claude Opus 4.8, Claude Opus 4.7, Claude Opus 4.6 and Claude Sonnet 4.6. Two limits apply. The feature is in beta and belongs to batches, so the synchronous Messages API keeps each model's usual max output. Also, Claude Opus 4.5 is absent from the list; its max output on the synchronous Messages API is 64K tokens.